# Questions and answers: skills and connectors for renewal work in Claude Cowork

**What is the difference between a skill and a connector?**
A skill structures a piece of work, and a connector lets Claude Cowork work directly with one of your systems. `/pipeline-review` and `/call-prep` are skills from the Sales plugin. Gong and Zendesk are systems that Cowork reaches through connectors.

**What does `/pipeline-review` produce?**
It examines the health of the pipeline. Deals are prioritized, risks are flagged, and the user receives a weekly action plan.

**When is `/call-prep` the better choice?**
Use it ahead of a sales call. It gathers account context, researches the attendees, and suggests an agenda.

**Where are connectors configured, and who controls them?**
Setup happens in Cowork under Customize → Connectors. Permissions and access remain under the user's control.

**How does a renewal risk audit learn about customer sentiment?**
The audit scores renewing accounts red, yellow, or green, and recent sentiment is one of its inputs. The Gong connector supplies it by reading each account's last QBR (quarterly business review) and recent call sentiment.

**Can support tickets influence the risk score?**
Yes, through Zendesk. With it connected, tickets that are open or were recently escalated are factored into the score.

**Is Zendesk required, and is it set up like Gong?**
Zendesk is optional for the audit, so the scoring can run without it. Its setup also differs, because Zendesk is added as a custom connector.